# Four ways to extend an agent: skills, MCP servers, prompts and tools

Anthropic's article "Building agents with Agent Skills" compares four options for giving an AI agent more to work with. Agent Skills are folders of instructions, scripts and reference files that an agent loads when a task calls for them. MCP is a standard for agent connectivity, and its servers link an agent to outside systems.

| Option | What it provides | When it loads | Context cost | Trade-off |
|---|---|---|---|---|
| Agent Skills | Procedural knowledge and scripts | On demand | About 100 tokens per skill until triggered | Depends on a well-written description to trigger |
| MCP servers | Connections to external tools and data | When the agent calls them | Varies | Provide access, not know-how |
| Prompts | Conversation-level instructions for one-off tasks | Every conversation they're included in | Always in context | The same guidance gets repeated across conversations |
| Traditional tools | Fixed functions | Always available | Descriptions in context | The model can't always modify or extend them |

Two of the options occupy context continuously: a prompt is present throughout each conversation that includes it, and a traditional tool keeps its description there. A skill costs roughly 100 tokens until something triggers it, and whether it triggers depends on how well its description is written.

Skills and MCP address different problems, according to Anthropic. An MCP server connects the agent to external tools and data, and a skill supplies the procedural knowledge needed to use those connections well. Anthropic says the two work together naturally and offers a competitive analysis skill as an illustration. That skill might coordinate web search, internal databases reached through MCP, Slack message history and Notion pages, then synthesize the results into a comprehensive report.